**What API rate limits measure in Claude Tag**

API rate limits in Claude Tag concern momentary request rate, not accumulated usage. A single task makes many API requests in short bursts, so the "I hit API rate limits" message can appear in Slack on an organization's very first request. The message isn't about the channel spend limit, and it doesn't mean anything is misconfigured. A message that mentions a spend limit is a different problem.